A logistics company gave ten developers Claude Code through the Claude Console API, and they were working with it quickly. The group has grown to two hundred, and Tomás in IT finds that every laptop is configured differently while finance asks who can spend how much.

This is the trade-off of Claude Code on the Console API: it is a fast way to start, but governance is left to each individual machine. Claude Enterprise puts the same Claude Code behind central controls. Identity and access run through the company's existing identity provider (IdP). Server-managed settings enforce tool, file and MCP (Model Context Protocol) policies on every client without device management software (MDM), although they arrive only after a user signs in. Spend caps cascade from the organization down to individual users.